**I inherited a service whose logs show calls to `claude.googleapis.com`. I've never seen that host. What is it, and what should the rest of the URL look like?**

That host belongs to Claude Models on Google Cloud (Anthropic managed), the offering in which Anthropic operates the Claude API and you use it through your Google Cloud project. Two more features of the URL confirm it. Your workspace ID is part of the URL, and the URL finishes with a Claude API path, for example `.../invoke/v1/messages`. The other offering, Claude Models on Google Cloud (Google managed), looks different in logs: its requests go to Agent Platform hosts such as `aiplatform.googleapis.com` and end in `:rawPredict` or `:streamRawPredict`.